**Checklist: which headers each EFS write must carry**

Three of the IAM roles in the Amazon S3 Terraform setup file for Enterprise Frontier Safeguards (EFS) are covered here: transcripts, review and verify. Their `s3:PutObject` grants differ in two conditions.

The *encryption condition* requires `s3:x-amz-server-side-encryption` to be `aws:kms` and `s3:x-amz-server-side-encryption-aws-kms-key-id` to be the full ARN of the bucket's KMS key. The *create-only condition*, `Null = { "s3:if-none-match" = "false" }`, requires an `If-None-Match` header, so S3 turns away a write to a name already in use.

| Role | Destination | Encryption condition | Create-only condition |
|---|---|---|---|
| transcripts | `transcripts/*` | yes | yes |
| transcripts (setup probe) | `transcripts/test-setup/*` | yes | yes |
| review | `review-cases/*` | yes | no |
| review | `review-summaries/*`, `review-notices/*` | yes | yes |
| verify | `verify/*`, `safeguards-data/verify/*` | no | no |

The prefix `review-responses/*` has no row because the review role cannot write there; it can only read and list it. That role can also read and list `review-cases/*`, but it has no `s3:GetObject` on summaries or notices, where creating new objects is all that these statements allow. A session whose source identity is `anthropic-efs-review-removal` is excluded from every one of these review write, read and list statements.

The verify role serves "Test setup" and later checks. Under its two prefixes it puts, gets, deletes and permanently deletes probe objects and lists their versions. It also reads the bucket's configuration, and it may call `kms:GenerateDataKey` and `kms:Decrypt` on the bucket's key only by way of S3, through a `kms:ViaService` condition.